WIF with SPIFFE and WIF with Kubernetes are two Workload Identity Federation routes from a Kubernetes cluster to the Claude API. The SPIFFE route fits a cluster that runs SPIRE, the open-source SPIFFE implementation, and authenticates with JWT-SVIDs (signed workload identity tokens). The Kubernetes route is the option for a cluster without SPIRE and uses the cluster's native projected service-account tokens. SPIRE-based federation also reaches beyond clusters, to virtual machines and bare-metal hosts that run SPIRE Agent.